**Not approved on a change: the edit stays, the limit stays**

**Not approved** is the status that a live Linked billing app takes when Anthropic rejects a change to it. The rejection undoes nothing: the edit remains in effect, and new connections remain limited to test users. You can't publish the app again yourself, and further edits don't trigger another review. To request one, contact [Anthropic support](https://support.claude.com/en/articles/9015913-how-to-get-support). Linked billing is part of Claude Platform OAuth, a beta service.